`joinWithRetry` is the example function that the partner-built Zoom plugin's bot-authentication reference offers for bots using an OBF (On-Behalf-Of) token, which requires the authorizing user to be in the meeting. By default it tries `ZoomMtg.join` up to 5 times, pauses 3 seconds after each `MEETING_FAIL_AUTHORIZED_USER_NOT_INMEETING` error, and rethrows any other error without retrying.

```javascript
async function joinWithRetry(joinOptions, maxRetries = 5) {
  for (let i = 0; i < maxRetries; i++) {
    try {
      await ZoomMtg.join(joinOptions);
      return; // Success
    } catch (error) {
      if (error.code === 'MEETING_FAIL_AUTHORIZED_USER_NOT_INMEETING') {
        console.log(`User not in meeting yet. Retry ${i + 1}/${maxRetries}`);
        await sleep(3000); // Wait 3 seconds
      } else {
        throw error; // Different error, don't retry
      }
    }
  }
  throw new Error('Max retries exceeded - user never joined meeting');
}
```